**Q: Is it OK to keep a few of our plugin's files in Git LFS? One of them is used by a hook that blocks certain actions.**

Don't store them there. When a marketplace repository keeps a plugin's file in Git Large File Storage (LFS), Claude Desktop on 3P installs a placeholder instead of the file. The **Plugins** page can then show a "Some plugin files couldn’t load" warning.

Your hook is the serious risk. A hook that needs the file stops working, and that can let Claude take the actions that the hook is meant to block.

Commit all of the plugin's files as regular files in the repository, because Claude Desktop doesn't fetch files stored in LFS.